Granting privileges quickly raises security risk, and a person's patterns of behavior take longer periods to show. Trust likewise grows from conduct demonstrated across time, and understanding a project deeply takes continued engagement with it. These four considerations explain why the Model Context Protocol (MCP) project makes contributors wait out minimum timelines before advancing. The timelines, which serve security and trust-building, are part of SEP-2148, the MCP Contributor Ladder proposal created 2026-01-15.